The response structure of the Claude API's code execution tool is an interleaved series of text and tool result blocks. The block types are:

- `text`
- `server_tool_use`
- `bash_code_execution_tool_result`
- `text_editor_code_execution_tool_result`
- `code_execution_tool_result`

The last type is possible only in some requests, namely those where another tool lists code execution in its `allowed_callers`. Web search versions from `web_search_20260209` onward do that by default.